An accountant has a client engagement letter with a box at the end reserved for his signature. He asks how Claude could learn where that box sits without him measuring the page.

The answer lies in the second step of `/pdf-viewer:sign`, a command of the PDF Viewer plugin in Anthropic's anthropics/knowledge-work-plugins repository. The command opens the document with the `display_pdf` tool. If the PDF is already open in the viewer, it can reuse the existing `viewUUID`, the identifier of that view, instead.

Claude is then told to check the returned `formFields`, the document's form fields, for any of signature type. Such fields include a page and bounding-box coordinates, meaning the rectangle that the field occupies. If the accountant's box is a signature-type field, those values tell Claude where his signature image belongs.